A price-comparison service for car parts lets Claude query supplier catalogs through tools. To keep a single shopper question from triggering round after round of lookups, each team added its own counter variable inside the loop, and the Go and PHP versions have already drifted apart.

The counters can go. The SDK tool runner on Claude Platform (beta), which runs Claude's tool calls and yields each message, has a built-in cap. When the option is set, the runner stops on reaching it, or earlier if Claude returns a message without a tool use. The name follows each language's convention:

- General name: `max_iterations`
- Go: `MaxIterations`
- Java: `.maxIterations()`
- C# and PHP: `maxIterations`

The cap is opt-in. Left unset, the loop continues until Claude stops requesting tools or the code exits with `break`.